An integration that retrieves call or text-message logs from Zoom Contact Center has two OAuth scope variants listed for each kind of log. SMS logs are listed under `contact_center:read:sms_log:admin` and also under `contact_center:read:sms_log:master`. Voice call logs follow the same pairing with `contact_center:read:voice_call_log:admin` and `contact_center:read:voice_call_log:master`. These admin and master entries come from the granular scopes reference in the Zoom plugin for Claude.